**Three ways regulatory items reach reg-feed-watcher: a comparison**

The `reg-feed-watcher` skill in the regulatory-legal plugin of anthropics/claude-for-legal draws its items from three feed tiers, which differ in cost, availability and handling.

| Tier | Contents | When it applies |
|---|---|---|
| 1, free feeds | Federal Register API and direct regulator RSS | Always active; every installation has it |
| 2, paid feeds | A paid regulatory feed MCP and the CourtListener MCP | Additive: used if configured, skipped if not |
| 3, manual entry | Regulatory text or a summary pasted by the user | Additive; works regardless of subscription status |

Tier 1 yields structured data through the Federal Register API at `https://www.federalregister.gov/api/v1/documents`. According to the skill, this API covers all US federal agencies and can be queried by agency slug, date range and document type. Each result carries the document type, title, abstract, effective date and citation, plus the comment deadline when the document is an NPRM, a proposed rule.

Manual entry skips retrieval altogether. The pasted content counts as one item, needs no feed pull, and moves straight to Step 2, the step where items receive a materiality tier. Its origin is recorded as "manual entry".

Because several feeds can carry the same document, the skill tells Claude to de-duplicate across tiers and to prefer the richest source when building the enriched output. A rule that arrives through both the Federal Register API and a paid feed should therefore not be listed twice. After a pull, Claude is also told to record the check timestamp, and the next scheduled run pulls from that point forward.